**My agent is missing a flow. Will `/review-commerce-agent` add it while converting?**

No. In the commerce-builder plugin for anthropics/commerce-agents, `/review-commerce-agent` converts the rows you pick from its comparison with the reference, and it leaves a flow that the agent lacks to a separate command, `/add-commerce-flow`. That command takes the flow as its argument, in the form `/add-commerce-flow <flow>`, and adds one shopping or merchant flow to an existing agent: it copies the flow's skill, wires the tools it calls, and authors its first eval cases. It reads the decision record that the review writes into the project's `CLAUDE.md`.